**True or false: five claims about Claude Managed Agents on Amazon Bedrock**

Decide on each statement before reading its answer. All five refer to the beta that AWS operates.

**1. "The inference geo setting picks where the model runs."**
False. That setting isn't available. A new agent needs an inference profile ID as its `model`, and the ID's prefix selects the location, as `us.` does in `us.anthropic.claude-sonnet-5-5`. The agent also needs an IAM role in `execution_identity`.

**2. "A coordinator can be used, but advisors can't."**
True. `coordinator` is the one multiagent type on offer. Advisors and `multiagent_20261001` are both unavailable.

**3. "An MCP toolset's policy applies only to the tools that its gateway had at setup."**
False. A permission policy governs whether tool calls need approval, and an MCP toolset's policy also covers tools that its AgentCore Gateway adds afterward. When the policy is `auto`, such a tool can run without your approval.

**4. "Evaluating a tool call under `auto` can involve additional model requests."**
True. Claude Managed Agents can send extra model requests for that evaluation. How AWS charges for them is described in the Charges section of AWS's guide to Claude Managed Agents.

**5. "A client that works on the Claude API already handles calls that wait for approval."**
False as a general rule. On the Claude API, the calls of the agent toolset (the built-in tools) don't wait by default, so a client written there might never have needed that code. On Amazon Bedrock, the client must handle calls that wait.